Priya leads a small backend team, and six months after a heated meeting nobody can remember why they picked one database over another. She wants the next big technical choice written down along with its reasoning.

The `architecture` skill does this job. It is part of the Engineering plugin in Anthropic's anthropics/knowledge-work-plugins GitHub repository, at `engineering/skills/architecture/SKILL.md`. It creates an Architecture Decision Record (ADR), a document recording a design decision with its trade-offs and consequences, or it evaluates a system design.

Priya installs the plugin:

```bash
claude plugin marketplace add anthropics/knowledge-work-plugins
claude plugin install engineering@knowledge-work-plugins
```

She then invokes the skill in this form:

```
/architecture $ARGUMENTS
```

The argument hint is "<decision or system to design>", so in place of `$ARGUMENTS` she types the choice her team faces.